**Handling both outcomes of an EFS setup check in Python**

Code that asks Anthropic to check a customer-owned Amazon S3 bucket for Enterprise Frontier Safeguards (EFS, in beta) should plan for a refusal as well as a status. When Anthropic refuses the bucket's region, name, or AWS account ID, a 400 error comes back, `error.details.error_code` is absent, and `message` explains the next move. The status is read from `storage.status.type`, because the checking happens during the request. The bodiless Admin API call behind this is `activate`, shown here in the Python SDK with an External Storage ID:

```python
client = anthropic.Anthropic()

storage = client.beta.organization.external_storage.activate(
    "estrg_01SDCCSbTxrXDpWc1phhtcfK"
)
print(storage.status.type)
```